**Q: New to Claude connectors here. Could each of my customers bring their own OAuth client for our remote MCP server?**

Yes, through the `custom_connection` authentication type, also described as credentials entered at connection time. It asks each customer for the OAuth client Claude should use, instead of Claude registering one or Anthropic holding one.

The requirement is that every customer can create an OAuth client in your product. That usually means an administrator sets up the connector for their organization. If your customers can't create OAuth clients, use a Client ID Metadata Document (CIMD) or Dynamic Client Registration (DCR) instead. `custom_connection` works with a Universal URL or a URL pattern listing, but not with Multiple URLs.